**Scheduled deployments halt, not only fail once**

Scheduled deployments start Claude Managed Agents (beta) sessions on a schedule, using a particular agent version. If the model behind that version is retired, the next scheduled run fails and the deployment then stops starting sessions. An update to the agent leaves the deployment on the old version, so the remedy has a separate step: move the deployment to the new agent version, before the model's retirement date.